**Questions and answers: per-message effort on Microsoft Foundry**

*What is the feature?*
Per-message effort changes Claude's effort level partway through a conversation. The application adds a `role: "system"` message with empty `content` and a new level in `output_config.effort`, and leaves the request's top-level value alone, so the cached prefix still matches. It is a beta feature of the Messages API. Only select models have it, and each platform has its own list.

*Does Microsoft Foundry have a single list of supported models?*
No. The list depends on how the model is hosted, and the two hostings differ.

*Which models work on Microsoft Foundry (hosted on Azure)?*
Five, all in beta: Claude Opus 5.5, Claude Opus 5, Claude Sonnet 5.6, Claude Sonnet 5.5 and Claude Haiku 5.5.

*Which models work on Microsoft Foundry (hosted on Anthropic)?*
Ten, also in beta. They are the five above plus Claude Fable 5.2, Claude Mythos 5.2, Claude Fable 5.1, Claude Mythos 5.1 and Claude Opus 5.6. This list matches the one for the Claude API and for Claude Models on Google Cloud, in both its Anthropic managed and Google managed forms.

*Our team wants per-message effort with Claude Opus 5.6 on Foundry. Which hosting fits?*
Microsoft Foundry (hosted on Anthropic). Claude Opus 5.6 is absent from the Azure-hosted list, as are all the Fable and Mythos models.

*Is anything needed besides the system message?*
Yes. The request must carry the beta header value `mid-conversation-output-config-2026-07-01`. Without it, the request fails with a 400 error, `messages.N.output_config: Extra inputs are not permitted`, where `N` is the index of the `system` message in `messages`.